The "Prefill not supported" error is a 400 error listed on the Claude API errors page. It concerns Messages API requests with a prefill, which is developer-written text in an `assistant` message that comes last in `messages`. Claude 4.5 and earlier models accept a prefill unless they are retired on the platform in use, and all other models return the 400. An `assistant` message located earlier in `messages`, such as one between two `user` messages, doesn't count as a prefill.